**The security approval dialog for Claude Code server-managed settings**

The security approval dialog is the prompt through which Claude Code asks a user to accept certain server-managed settings, the organization configuration available on Claude for Teams and Claude for Enterprise. It appears in interactive sessions that are able to display it and that don't qualify for skipping it. Sessions that fetch the settings with an API key, with the `CLAUDE_CODE_OAUTH_TOKEN` variable, or through a Claude apps gateway sign-in fall in this group. Settings that need approval are applied only after the user is asked, and rejecting them makes Claude Code exit.